A department administrator is finalizing the budget for a physics group that already pays for Claude. She has heard that Anthropic's research features are being folded into Claude, and she needs to know whether to add a new line for them.

According to Anthropic's announcement of December 15, 2026, Claude Science, which was moving from a standalone app into Claude on web and desktop, is included in paid plans, with no change to pricing. Since her group is already on a paid plan, Claude Science is part of what it has. She should also note the product's status for the faculty who ask: as of that announcement, Claude Science is in beta.